**When the tool catalog runs into the thousands**

A platform that exposes many internal operations to Claude can end up with thousands of tools. The Claude API handles that scale by letting Claude find the tools it needs and load them as the need arises. Anthropic's infrastructure runs this discovery, so it adds no handler code to your application. The server tool responsible is the tool search tool, identified as `tool_search`.